Calling Zoom's token endpoint only when no token is cached takes a Redis lookup followed by a conditional request. The partner-built Zoom plugin's oauth skill, in Anthropic's knowledge-work-plugins repository, shows this in JavaScript:

```javascript
let token = await client.get('zoom_access_token');

if (!token) {
  const response = await axios.post('https://zoom.us/oauth/token', ...);
  const { access_token, expires_in } = response.data;
  await client.setex('zoom_access_token', expires_in - 10, access_token);
  token = access_token;
}
```

Here `client` is a Redis client. On a cache miss, the code posts the request, takes `access_token` and `expires_in` from the response and caches the result. These lines come from the skill's example function `getToken`.